"Reminding a quiet agent to send progress updates" is the pattern for a turn that stays silent even after the system prompt has requested updates. It has two parts. The app counts the tool-calling steps that pass with no update, and it sends a turn-scoped system message asking Claude for one. Progress updates are the short notes that supported models, Claude Opus 5.5 among them, write between tool calls. Showing them is a beta Messages API setting, `thinking.display` set to `"updates"`.